**I tried guessing at start and end date parameters for the Compliance API Activity Feed. How do I actually ask for uploads during April 2026 only?**

The time window is expressed with dotted sub-parameters on `created_at`: `created_at.gte` (at or after), `created_at.gt` (after), `created_at.lte` (at or before), and `created_at.lt` (before). They combine with other filters such as `activity_types[]`.

```bash
curl --fail-with-body -sS -G \
  "https://api.anthropic.com/v1/compliance/activities" \
  --data-urlencode "activity_types[]=claude_file_uploaded" \
  --data-urlencode "created_at.gte=2026-04-01T00:00:00Z" \
  --data-urlencode "created_at.lt=2026-05-01T00:00:00Z" \
  -H "x-api-key: $ANTHROPIC_COMPLIANCE_ACCESS_KEY" \
  -H "anthropic-version: 2026-10-21"
```

Drop the `created_at.lt` line and the request selects file uploads from April 1, 2026 onward, with no upper bound.